# Design Note: How a Visual Identity Reaches Claude

When Claude creates brand assets such as business cards, flyers and QR codes, the style can be conveyed through several kinds of input. Claude can begin from an idea, a handwritten sketch or a brand document, and it carries the preferred style across formats.

**Written rules.** A brand guidelines document holds the specifics that keep materials visually consistent. It can state typography choices (fonts, sizes, weights), a color palette with hex codes and guidance on when each color is used, spacing rules for margins, padding and hierarchy, and an aesthetic direction covering mood, style and design principles.

**Visual examples.** Some qualities are difficult to put into words. Instead of writing a lengthy description, a user can upload screenshots of designs together with brand styling documents and say "match this visual approach." Claude reads the typography style, the relationships between colors, the spacing rhythm and the overall mood from them.

**Knowledge from the conversation.** A design collaboration produces insights of its own, and Claude can collect them. At the end of the chat, the user asks for a brand guidelines document built from what was discussed and created. For a coffee shop with a watercolor look, the request could cover exact hex codes and usage rules, typography specifications, the watercolor and letterpress aesthetic principles, the paper grain texture approach, and how to maintain the handcrafted quality. The same kind of document that serves as an input therefore also comes out of the session, ready to be provided as reference in future work with Claude.